A C++ programmer maintains a conference-room control program that runs on Windows, macOS and Linux machines and joins Zoom meetings. When a room reports trouble, he has no SDK activity record to examine. The fix is to enable logging in the Zoom desktop SDKs. The "SDK Logs & Troubleshooting" reference in the Zoom plugin, part of Anthropic's knowledge-work-plugins repository, gives a single C++ snippet covering Windows, macOS and Linux. It sets two fields on the initialization parameter object, `initParam`: `enableLogByDefault` switches logging on, and `logFilePrefix` supplies the prefix for log file names.

```cpp
initParam.enableLogByDefault = true;
initParam.logFilePrefix = L"zoom_sdk";
```

The desktop flag is named `enableLogByDefault`, whereas the same reference's iOS and Android examples use `enableLog`. The reference describes SDK logs as useful for diagnosing issues during development and for Zoom support escalations.